Established cloudflared connections survive when an MCP tunnel's token is invalidated. That behavior makes a no-downtime swap of the secret possible on Claude Platform, where MCP tunnels are a research preview: existing connections stay up while you roll out the tunnel stack again with the newly issued token, and afterward they drain. The control that starts this sequence is **Rotate token**, found with the **Token** field on the tunnel's detail page in the Claude Console and usable by organization admins.